Right after a storage change, a knitting-pattern shop's assistant handles today's swatch photos normally but returns a `500` error for anything from last season. The developer checks the change log: the self-hosted Claude Managed Agents server used to keep uploads in a local folder and now points somewhere else.

The cause lies in how the Files API, in preview on self-hosted servers, treats its file store. Files stay in the first store that held them, and files in an earlier directory return a `500` error until the server is changed back. The fix is to set the store to that earlier directory again, which is possible only if the directory was kept.

An earlier bucket behaves differently: the server can still read it if it has access. A `400` error can have another cause, a request sent without the `self-hosted-files-2026-12-09` beta.